One skills verification run in the MCP Inspector reads at most 256 skills and 64 MiB (`67108864` bytes) in total by default. Those ceilings change through `skillCatalogMaxSkills` and `skillCatalogMaxBytes` in the server's catalog entry, each taking a positive integer. The Network log has its own ceiling of `1000` HTTP requests per server, and here `0` is allowed and removes the limit. That log size is controlled by `maxFetchRequests`.